**Onboarding checklist for Claude in Amazon Bedrock: required vs. nice to have?**

*My draft lists "install the AWS CLI" as step one and marks it as a must.*

Swap the priorities. The requirement is an AWS account with Amazon Bedrock model access enabled for the Claude models you intend to use. If a project will call both Claude Sonnet 5 and Claude Haiku 4.5, for example, model access needs to be enabled for both. The setting is under Amazon Bedrock model access in the AWS console.

The AWS CLI belongs in the optional column. Having it installed and configured helps with credential management, but it isn't a requirement for Claude in Amazon Bedrock.